An engineering manager at a logistics company is planning to list the team's shipment-tracking server publicly, and she asks how stable the listing service is and where complaints go. The service in question is the MCP Registry, where Model Context Protocol (MCP) servers are published, and it is currently in preview. Until general availability, breaking changes may occur, and so may data resets. Her plan should therefore allow for the registry's behavior shifting and for its data being reset during this period. When her developers run into a problem with the registry, the place to report it is the GitHub issue tracker at https://github.com/modelcontextprotocol/registry/issues.